**Which Ruby SDK version creates or renames a bundle**

Creating a Claude Tag Bundle or giving one a new name from Ruby became possible on 2026-12-22, when Anthropic Ruby SDK 2.25.0 added that support. Working with a bundle's credentials and domains arrived in the same version. Read-only repositories came earlier: the 2.21.0 release of 2026-12-14 was the one that added them to Claude Tag Bundles.